The phrase ``a `tool_result` that holds a `tool_reference` block`` identifies a 400 `invalid_request_error` that the Claude Messages API returns for async tools. It means that a running result (`status: "running"`) or a late result (one that follows an earlier result of the same call) has a `tool_reference` block in its `content`. A lone block triggers it too, because a call that returns these blocks accepts a single result. To pick the fix, check where the blocks sit: in the call's first result, in a progress update, or in the late result that ends the call.